The founder of a veterinary booking app worries that each time Claude checks her open-slot calendar, a per-lookup fee will land on the invoice. She has been caching answers for hours to avoid it, so pet owners see slots that are already taken.

Her calendar function is a client-side tool: Claude returns a structured call, and her own application runs it. The Claude API adds no special charge for that. The request is priced like any other Claude API request, by input and output tokens, which include the tokens of the tool definition, the call and the result.

Server-side tools, which run on Anthropic's infrastructure, work differently. They can incur extra charges based on their specific usage. If she later adds web search so Claude can look up pet food recalls, she will pay per search performed, on top of tokens.